At a downtown parking garage, a Claude agent can ask the backend to raise the exit barrier. During code review, someone notices that the handler lifts the barrier unless a request is explicitly flagged as bad, and that it replies "refused" to the flagged ones.

Both habits are wrong for Claude Managed Agents. The barrier function is a custom tool, run by the garage's own code, and each `agent.custom_tool_use` event carries a verdict in `evaluated_permission`. Only two cases permit execution:

- The value is `allow`: run the tool and send a `user.custom_tool_result`.
- The value is `ask`, and the client has approved the call with a `user.tool_confirmation`: run it afterwards and send the result.

A denied call is left alone. The barrier stays down, and the handler sends no `user.custom_tool_result` for it, not even a refusal message.